**Is a handful of IT people enough for our Claude Desktop on 3P pilot? And what should they try?**

Use a mix of roles when piloting Claude Desktop on a third-party provider. Where they apply, include a Claude Code CLI developer, a user of each restricted model, and someone from each identity group.

Have the pilot cover:

- the history import and each connector
- web search on every network users work from
- the Primary Owner's history
- what users see when a request is flagged
- resuming a CLI session
- cost reporting by user
- how spend appears in your provider's billing console

Fix what turns up and update your user guide before the waves begin.